Webhook coverage in Claude Managed Agents grew by three event groups on June 30, 2026: agent events, deployment events and deployment run events. Together they covered the lifecycle of agents, deployments and deployment runs. An application could use them to react to a newly published agent version, a paused deployment or a failed scheduled run, with no polling required.